**An annotated `file` object, field by field**

When a member of a Claude Enterprise organization uploads a file that an Inference hooks file check (beta) covers, the organization's AI security server receives a file frame and answers allow or deny. This illustrative `file` object has content included, with `data` shortened:

```json
{
  "file_name": "roadmap.docx",
  "media_type": "application/vnd.openxmlformats-officedocument.wordprocessingml.document",
  "size_bytes": 51200,
  "sensitivity_labels": {
    "type": "found",
    "labels": [
      {
        "type": "mip",
        "label_id": "55555555-5555-5555-5555-555555555555",
        "entra_tenant_id": null
      }
    ]
  },
  "content": { "type": "base64", "data": "UEsDBA==" }
}
```

**The first three fields** are claims rather than facts. The caller can choose `file_name` and can influence `media_type` and `size_bytes`, and none of them need match the file. Anthropic can also clean or shorten the name.

**The label** has `type` `"mip"`, which marks a Microsoft Purview Information Protection label. `label_id` is its GUID, lowercase and without braces. `entra_tenant_id` would hold the GUID of the tenant that the label names, in the same form. It is `null` here, as it is whenever the label doesn't name exactly one tenant as a GUID. The entry reports what the file says about itself. A label is only text in the file, and anyone able to edit the file can change or remove it.

**The content** has `type` `base64`, so `data` holds the whole file as the upload route received it, in padded base64 (RFC 4648 section 4). Those bytes are unchecked and can be malformed or built to harm a parser. The alternative shape is `{"type": "not_sent", "reason": ...}`, where `reason` is `not_supported` (the upload route doesn't send content), `not_enabled` (the organization hasn't turned content on), or `null` if neither fits.